A "subagent", as the audit step of Anthropic's single-agent-loop-kit skill defines it, is anything with its own system prompt and its own model loop or context that another agent or a router calls. The audit is the step in which Claude finds every agent in a multi-agent system. To locate subagents, it is told to look for prompt files and prompt strings and the code that sends them; agent classes, graph nodes, handoff or delegate tools and "agents as tools"; and agents exposed to the main agent through MCP.